`Authorization: Bearer <token>` is the header for an OAuth token in raw HTTP calls to the Claude API, meaning calls made without an SDK:

```
Authorization: Bearer <token>
```

The `x-api-key` header is not a substitute for this kind of credential. An OAuth bearer token sent through `x-api-key` causes a 401 `authentication_error`.